Sofia, a platform engineer, is drawing an architecture sketch for her team. She knows Claude will call Asana on the team's behalf, and she has pencilled the Asana token inside the sandbox box, as if it were pasted into Claude's working environment. She wants to confirm that before sharing the sketch.

The token belongs elsewhere in the picture. For the Claude Tag Asana connector, the Agent Proxy injects the credential at the network boundary, outside the sandbox. The credential in question is the personal access token from a dedicated Asana seat for Claude, which an admin enters in the **Claude's personal access token** field of the connect form. The connector calls Asana's HTTP API, with **Allowed websites** preset to `app.asana.com`. Sofia redraws the sketch with the Agent Proxy at the network boundary and marks that point as where the Asana credential is added.